**`trigger_phrase` input of the Claude Code GitHub Action**

`trigger_phrase` is an optional input of the Claude Code GitHub Action that sets the phrase Claude responds to in comments. Its default is `@claude`, so the following step states the default explicitly:

```yaml
- uses: anthropics/claude-code-action@v1
  with:
    anthropic_api_key: ${{ secrets.ANTHROPIC_API_KEY }}
    trigger_phrase: "@claude"
```

With the default phrase, a comment has to contain `@claude` as a complete word. Writing `/claude` or `@claude-bot` does not trigger a response.